**Q: New to Entra here. Doesn't a user just have one email address? How can Claude be getting two?**

A Microsoft Entra ID account has several email-like attributes, and their values can differ:

- `userPrincipalName` is the default SCIM `userName` mapping and may be in employee ID format.
- `mail` holds the standard email and is commonly used for the OIDC or SAML email claim.
- `proxyAddresses` is commonly used for the Exchange / M365 primary address.
- `otherMails` holds alternative contact emails and may contain aliases or secondary addresses.

On Claude Enterprise plans and Console organizations using SCIM provisioning, trouble starts when SCIM (which creates the seats) reads one attribute and single sign-on sends another. Claude requires an exact string match, so the login is blocked.